**How srt treats a broken settings file**

`srt`, the Anthropic Sandbox Runtime command, treats a settings file that exists but is empty, cannot be read or does not validate as an error. It says so and exits, and it does not fall back to its built-in defaults. Those defaults are a different config rather than a weaker one: falling back would drop the file's `denyRead`, `allowRead` and credential rules along with everything else the file said. A file named with `--settings` is handled the same way and must also exist.